**Q: I've managed ad accounts for years and I'm careful about what I connect to them. I noticed something called google-reporting inside the Flai Google plugin. What does it do, and does it edit campaigns?**

According to its Claude marketplace listing, google-reporting is the part of FlaiData's Flai Google plugin that does three jobs: it analyzes Google Analytics and Google Ads, it compares campaign performance, and it explains trends. The listing says it does this "using the connected read-only tools." Read-only means those tools retrieve data without changing it, so the work described for google-reporting is analysis and not campaign editing. Asking how two campaigns performed against each other, or asking for an explanation of a trend in your numbers, fits what it is described as doing.